**A bare-subdomain route that never matches**

Suppose `routes` in an MCP tunnel proxy (Claude Platform, research preview) has the key `wiki`, and requests arrive for `wiki.<tunnel-domain>`. If the proxy has not been given the tunnel's base domain, it has no suffix to strip and expects keys that are exact full hostnames. One fix is to spell the whole hostname out as the key. The other keeps `wiki` and supplies the tunnel's assigned base domain in `tunnel_domain`, the field that is required whenever keys are bare subdomains.